"We're on AWS, but which door into Claude keeps the footnotes?" asks the editor of a local-history archive's Q&A site. Visitors currently see the newspaper clipping text that backs each answer, and she does not want to lose that when the developer picks a route.

Those footnotes come from citations, a Claude feature that returns the supporting passages from the documents in a request. Three AWS routes support it:

- Claude Platform on AWS
- Amazon Bedrock
- Amazon Bedrock (bedrock-runtime)

Each of them offers citations in the Messages API with all models, so this requirement rules none of them out. The developer supplies each clipping as a `document` content block with citations enabled. In the response, a text block backed by a clipping carries a `citations` list, and fields such as `cited_text` and `document_title` provide the content for the footnote.